When the shift lead at a wholesale bakery clicks Approve, the ordering assistant's code buys flour on the very next line. The developer wants the purchase tied to what the session actually accepted.

Anthropic's Python reference loop for Claude Managed Agents (Python 3.11+, `anthropic` 2.19.0+) splits approval from execution. Its `confirm` task asks the person through the app's async `approved_by_user`, posts the answer through a retrying `send` helper, and stops there:

```python
async def confirm(call) -> None:
    approved = await approved_by_user(call.name, call.input)
    await send({
        "type": "user.tool_confirmation",
        "tool_use_id": call.id,
        "result": "allow" if approved else "deny",
    })
```

The custom tool, a function the client runs, begins only after an `allow` confirmation shows up in the session's events as processed. A confirmation lacking `processed_at` is merely queued and the server can still drop it, so the loop skips it. Scripts holding an API key, a Claude API access token or a self-hosted worker's cloud credentials can approve their own calls, so keep those out of reach.